Tomás freelances on mobile apps and keeps his personal coding preferences in a file in his home folder. A new client's repository has only an `AGENTS.md`, so he renames his personal file each morning, fearing that it hides the client's instructions.

The renaming is unnecessary in Claude Code. By default, Claude Code (v2.1.277 or later) passes over `AGENTS.md` when it finds a `CLAUDE.md`, `.claude/CLAUDE.md`, or `CLAUDE.local.md` in the working directory or above it, but three kinds of file don't count in that check:

* the user-level `~/.claude/CLAUDE.md`
* an organization's managed `CLAUDE.md`, the one deployed centrally for all users on a machine
* files in `.claude/rules/`

These keep loading alongside `AGENTS.md`. Tomás can leave `~/.claude/CLAUDE.md` where it is, and Claude will have both his preferences and the client's instructions.